**Checking my understanding of the Zoom plugin's rest-api skill: I should look up Workforce Management paths in the reference file, and treat the examples folder as patterns only?**

Yes. In the Zoom plugin from Anthropic's knowledge-work-plugins repository, the file `workforce-management.md` says it is meant for endpoint discovery and inventory, meaning it is where you find which Zoom Workforce Management API endpoints exist and what their paths are. It points to the skill's `examples/` folder (written as `../examples/` from the references directory) for orchestration patterns, and it says explicitly that the folder is "not ... the canonical source of path names." When you need an exact path, take it from the reference file rather than copying it out of an example.